**Background compaction: model counts per platform**

Background compaction, the beta Messages API feature that summarizes a conversation while it continues, lists a different number of models depending on where Claude is accessed:

- Claude API: 18
- Claude Models on Google Cloud (Google managed): 17
- Microsoft Foundry (hosted on Anthropic): 17
- Amazon Bedrock (bedrock-runtime): 16
- Claude Platform on AWS: 14
- Amazon Bedrock: 11
- Microsoft Foundry (hosted on Azure): 7

The Google Cloud and Anthropic-hosted Foundry entries are the only two with the same count.